**Local connectors and MCP Bundles (MCPB)**

A local connector is a desktop extension that runs on your computer in the Claude desktop app. It is packaged as an MCP Bundle, abbreviated MCPB. Local connectors differ from the majority of Claude connectors, which are remote services that you sign in to. Both kinds serve the purpose of a connector: linking Claude to an outside app or service.